Five-minute smoke tests all pass after a hospitality software team moves its codebase-modernization agent to Claude Fable 5.2. The real jobs, however, run for hours, and the lead engineer wonders what else to check before rollout.

The migration guidance for Claude Fable 5.2 calls for running the longest agentic tasks, meaning multi-step work where the model acts through tools, and taking notes on five behaviors. Record each place where Claude Fable 5.2:

- stops early, ending a turn before the work is done
- asks for approvals it doesn't need
- goes quiet during a long turn
- delegates more than the task needs, such as starting extra subagents
- adds to existing code where the team wanted it restructured

This step follows setting `effort` and reviewing the carried-over prompts. The notes determine which prompt changes to make next, since fixes go in only for behaviors actually observed.